**We have backups, so ransomware recovery is covered. Or do attackers hit the backups too?**

They do. Mandiant found ransomware operators actively targeting backup infrastructure, along with identity services and virtualization management planes. Anthropic's Michael Moore cites that finding in "Seven security projects for defenders to start now" (December 2026) and draws specific advice from it. Keep immutable backups in a separate administrative domain, and use credentials for them that don't depend on your production directory. He also recommends testing full restores on a schedule.